**Limiting the sites a Managed Agents agent can reach**

A developer may want an agent to stay on certain websites, pull in less page content, or get search results suited to a particular place. Claude Managed Agents, a beta feature, handles all three through toolset configuration: a list of domains, a limit on fetched content, and a location for searches. Those settings belong on the `web_search` and `web_fetch` entries inside `configs` on the built-in `agent_toolset_20260401` toolset. Amazon Bedrock is the exception, because it doesn't offer these two web tools.